Only two items out of a long preserved history count toward input tokens when a Claude API conversation was summarized while an async tool was working: the tool call itself and its most recent result. This holds when the `compaction` block from threshold compaction (beta, `compact_20260112` edit) has a summary. Claude continues to receive both items. Summary or no summary, leaving the original messages before the block is what allows further `tool_result` blocks for the call to be accepted normally.